To get its certificate authority (CA) added, the setup component of a Claude Enterprise MCP tunnel goes through an Anthropic API that is still in beta. Your own code can call the same API with a setup token, and in that case the request has to carry this header:

```
anthropic-beta: mcp-tunnels-2026-06-22
```

The API is the tunnel certificate API, and the header is required for those calls.